Two colleagues at a design studio search on the same topic, travel expenses. The bookkeeper asks what the spending limit is. The art director asks what the team discussed about changing it. They expect different kinds of material to come first.

In Anthropic's enterprise-search plugin, the `search` skill makes authority, one of its ranking factors, depend on the type of question. The rule reads:

```
Official docs > wiki > chat messages for factual questions; conversations > docs for "what did we discuss" queries
```

The bookkeeper's question is factual, so an official document outranks a wiki page, and the wiki page outranks chat messages. The art director's question is a "what did we discuss" query, so the order changes and conversations outrank docs. The same expense document can therefore rank high on authority for one person and lower for the other.